**Q: Claude Desktop no longer asks "Open external link" when I click most links. Which setting turns that confirmation back on?**

There isn't one. Claude Desktop v5.1231.0 (2026-11-10) removed the "Open external link" confirmation for most links to other websites, on third-party deployments too, and no setting brings it back. The confirmation wasn't removed for every link, though. It still shows for some, such as:

- private IP addresses
- names ending in .local or .internal
- punycode (xn--) host names
- email or phone links

Seeing the prompt on one of those links, and not on most links to websites, is the expected behavior.